# A client-side tool and what follows from it

Anthropic defines the browser use tool, but your application runs it. A `browser_toolset_20260801` entry in a Messages API request lets Claude ask for actions such as `navigate` or `screenshot`, and your executor, the code that drives the browser, carries them out.

This division decides where data lives. The session, its downloads and any uploaded files stay on your side. The material you hand back to Claude does not: screenshots, page text and tab state enter the request. As request content they follow the standard retention policy, unless you have a zero data retention (ZDR) arrangement, in which case that arrangement governs them. The tool is ZDR eligible, though restrictions apply to Covered Models.

The division also makes reliability partly your work. Browser use has the same general weaknesses as the computer use tool, which controls whole desktops: latency, limits in vision accuracy, and exposure to prompt injection. The remedies written for computer use transfer to browser executors. They cover prompting, screenshot history management, action delays, action validation and logging.

Several platforms can serve the model side. Fourteen models support the tool on the Claude API, and the same fourteen do so on Microsoft Foundry (hosted on Anthropic) and on Claude Models on Google Cloud, whether Anthropic managed or Google managed. They are Claude Opus 5.6, 5.5, 5 and 4.8; Claude Sonnet 5.6, 5.5 and 5; Claude Haiku 5.5; Claude Fable 5.2, 5.1 and 5; and Claude Mythos 5.2, 5.1 and 5. Other platforms have their own lists.